Predictable replies make Rust code that calls Claude testable. With the beta Anthropic Rust SDK you can decide in advance that a Messages call answers "Hi!" and then assert on that text. Enable the feature with `cargo add anthropic --features test-util`, then queue the reply and call through the mock's client:

```rust
use anthropic::transport::mock::MockHttpClient;

let api = MockHttpClient::new();
api.push_message(Message::mock("Hi!"));
let message = api.client().messages().create(params).await?;
assert_eq!(message.text(), "Hi!");
```

The type that makes this possible is `MockHttpClient`, which needs the `test-util` Cargo feature turned on.